**`--write-restricted-token` in Anthropic Sandbox Runtime (srt)**

`--write-restricted-token` is the flag that the Anthropic Sandbox Runtime (srt) library always passes to `srt-win exec` on Windows (alpha). No setting exists that runs a sandboxed command under the sandbox account's ordinary token instead. Should the token fail to be created, or a command fail under it, srt reports the failure and does not retry with another token. The `srt-win` helper on its own still accepts a call that lacks the flag, but it refuses that call while a kept write grant exists, or when it cannot establish that none exists.